The `agent` argument of session creation in Claude Managed Agents decides which version of the agent a session uses. A bare string ID, or an object without `version`, resolves to the latest version at the time the session is created. An object of the form `{type: "agent", id, version: N}` pins version N for reproducibility. The string shorthand in the Python SDK:

```python
session = client.beta.sessions.create(
    agent="agent_abc123",
    environment_id=environment_id,
)
```